**My background compaction call returned, but `stop_reason` isn't "compaction"**

*No exception was raised. Should I swap in whatever content came back?*

No. In background compaction (beta on the Claude API, header `compact-2026-09-04`), only `stop_reason` `"compaction"` means that a summary was produced. Any other value means there is no summary, and you treat the request as failed. Keep your full history exactly as it is. In the Python SDK, where `summary` is the response and `sent` is the number of messages the request held, guard the swap like this:

```python
if summary.stop_reason == "compaction":
    history[:sent] = [{"role": "assistant", "content": summary.content}]
```

Since the failed request is no longer pending, you're free to start another compaction request.